**Capping spend versus giving Claude a token allowance**

To stop one session from costing more than a set sum of money, a developer on Claude Platform uses a session budget, a hard US dollar cap calculated from public list prices. A $5 cap in Managed Agents is entered as "500", because that amount is expressed in cents. A different need is letting Claude know its token allowance for an entire agentic loop so it can pace the work and complete it in time. The feature for that purpose is the task budget.